Someone who has just inherited a car-repair estimate tool finds a helper function that builds Claude model names by gluing strings together. A comment above it says "alias or pinned? not sure." She would like to replace the guesswork with the actual rules.

Those rules are on the Claude Platform page "Model IDs and versioning," at https://platform.claude.com/docs/en/about-claude/models/model-ids-and-versions. It explains how model IDs (the strings that identify a model), aliases and pinned snapshots work, which is exactly what the comment leaves open.

Guessing is risky because the ID for one model is not the same everywhere. Claude Opus 4.8, the legacy model that this tool uses, is `claude-opus-4-8` on the Claude API, Microsoft Foundry and Claude Platform on AWS. It is `anthropic.claude-opus-4-8` on Amazon Bedrock and `global.anthropic.claude-opus-4-8` on Amazon Bedrock (bedrock-runtime).